A manufacturing firm's on-call engineer is building expiry alerts for the tunnel that links Claude to a factory maintenance database. She has four credentials on her list and wants pages only for those that can break traffic.

Three of them qualify. Requests through an MCP tunnel in Claude Enterprise fail upon expiry of the connect token (which lets the tunnel client connect and receive requests), the server certificate (which identifies the proxy to Anthropic), or the certificate authority, the CA (which signs the server certificate). The fourth, the setup token, isn't needed by a running install.

Her alerts also depend on where the certificates come from. The 90-day server certificate and 5-year CA lifetimes assume that the tunnel stack's setup component created them. If the firm brings its own certificates, no setup token is needed at all, and the upkeep differs.